**Briefing: integration reporting in Part 0 of the law-student cold-start interview**

**Context.** In Anthropic's claude-for-legal repository, the law-student plugin's cold-start-interview skill places two questions in Part 0: who is using the plugin, and what is connected. They affect how the plugin works and leave its capabilities unchanged. Claude saves the answers to the plugin config under `## Who's using this` and `## Available integrations`. This briefing concerns the second question.

**What is checked.** The integrations are document storage connectors for Google Drive, SharePoint, Box and Dropbox, used to save outlines, flashcard decks and notes.

**The rule.** Claude must check what is actually connected, not what is configured. The skill calls a connector listed in `.mcp.json` *available* and reserves *connected* for one that is responding, cautioning that mixing them up destroys trust. A ✓ requires a successful response to a simple MCP tool call such as a list or search, and configuration alone never earns one.

**The report.** Findings take this form:

```
- ✓ [Integration] — connected (tested)
- ⚪ [Integration] — configured but not verified. Open your MCP settings to confirm.
- ✗ [Integration] — not found. [Feature] will fall back to [manual alternative]. [How to connect.]
```

The ⚪ mark applies when Claude cannot probe the connector from where it is running.

**Help with missing connectors.** Claude tells the user how to connect whatever shows as not connected. For Box, the skill's example path in Claude Cowork is Settings → Connectors → Add → Box → sign in. In Claude Code the user adds the Box MCP to the config or uses `/mcp`. Once Box is connected, documents are pulled automatically, and until then the user pastes them.

**Consequence of having none.** Local file access is enough for every feature. Anything that would use an absent connector drops to a manual alternative and does not fail silently.